**Changing Claude's instructions while tools are running**

An operator may need to tell Claude mid-loop that plan mode has ended, without touching the top-level system prompt or invalidating preserved thinking. On the Claude API, keep the assistant message with its `thinking` and `tool_use` blocks, and follow it with the user message holding the `tool_result`. If the model accepts system messages, the instruction goes after both as a system message:

```json
[
  {
    "role": "assistant",
    "content": [
      { "type": "thinking", "thinking": "", "signature": "..." },
      { "type": "tool_use", "id": "toolu_01", "name": "run_tests", "input": { "path": "tests/" } }
    ]
  },
  {
    "role": "user",
    "content": [
      { "type": "tool_result", "tool_use_id": "toolu_01", "content": "2 failed, 48 passed" }
    ]
  },
  { "role": "system", "content": "Plan mode is off. You can edit files." }
]
```